A watchlist alert that sends a notification is how many teams still picture an agent, in the view of an Anthropic and Rogo webinar description. It contrasts this with agents that operate in the background, activate when something happens, and move work along with nobody prompting them. The name given to this second kind is the long-running, event-based agent, the subject of "Building Long-Running Agents for Finance with Rogo and Claude".